**Walkthrough: assembling a train-only packet for the analyzer**

During eval hill-climbing on a Claude-powered app, a fresh analyzer subagent proposes each round's change and must never see held-out test data. The runner writes a trace for every case, so the packet has to be filtered.

**1. List trace files.** Traces are named `<vN>/traces/<case_id>_rep<k>.json`. This Python, run from the flow directory, keeps those whose case is in `train_ids`:

```python
import glob, json

state = json.load(open("_state.json"))
paths = [p for cid in state["train_ids"]
         for p in glob.glob(f"v2/traces/{cid}_rep*.json")]
```

The analyzer later repeats these paths, each beside a verbatim quote, for any trace it uses as evidence.

**2. Pass the train rows of `results.jsonl`.** They carry each case's full `grade` dict. The analyzer uses them to find the worst cases on the target metric and a couple of the best for comparison.

**3. Filter `trajectory/scores.tsv`.** How test rows move across rounds is held-out signal. Reduce the file to train rows before choosing focus cases, and end the prompt with "Do not reference test cases."

**4. State the round's terms.** The prompt names one target metric and whether higher or lower is better, the guardrail metrics that must not regress, and the off-limits list.

**5. Give the noise floor.** Write it as roughly ±X on the target metric. If even a total fix would fall inside that band, the analyzer should say so and return no diff.